**Q: I'm sketching my first Android app on Zoom's Video SDK. What overall shape does the Zoom plugin for Claude suggest?**

The Video SDK skill of the partner-built Zoom plugin, which lives in Anthropic's knowledge-work-plugins GitHub repository, includes an Android architecture concept built around one central component. The Android UI layer calls a Session ViewModel/Controller, the piece of the app that manages the video session. That controller has two outbound connections. One goes to the Zoom Video SDK for Android, and the other goes to a Token API. In this layout the screens have no direct call into either the SDK or the token service, because both of those connections start at the controller.